`.inputTokensTrigger(N)` does not exist on the builder of a context editing strategy in the Claude API Java SDK. An edit such as `BetaClearToolUses20250919Edit` or `BetaClearThinking20251015Edit` has no direct shortcut of that kind. Its trigger is a `BetaInputTokensTrigger` object, which is built on its own and then passed to the edit's builder. Context editing is a beta feature used through `client.beta().messages()`, and `javap` on the edit and trigger classes lists the exact setter names.